Someone who keeps meetings in Fireflies and wants Claude to find what was said, produce summaries or take action on those meetings can add a marketplace connector built for this. The same connector covers work that spans many calls, because Claude can dispatch Fred, the AI assistant made by Fireflies, to handle it. In the Claude marketplace the connector appears under the name Fireflies.